Staff at small businesses can build practical collaboration skills through a course from Anthropic that counts the digital payments company PayPal as a partner. The course applies to those who handle customer interactions, manage the back office, run supply chain operations, or lead the business. Its name is AI Fluency for Small Business.